**Q: Checking my understanding of Anthropic RBAC permissions in Terraform: `capability_access_all_ga` is the narrower blanket mode, limited to stable features?**

That's correct. In the `anthropic_beta_rbac_role_permissions` data source of the public beta `anthropics/anthropic` provider, an `organization` grant can carry one of two blanket capability-access modes as its `action`. The wider one, `capability_access_all`, grants every product-feature entitlement except `inference_hooks_inspection`. The narrower one, `capability_access_all_ga`, grants the subset of those entitlements that are for stable features.

That subset is taken as it stands at permission-check time, so the row's coverage is determined when a permission is checked. Like `capability_access_all`, the `capability_access_all_ga` mode does not grant model-access entitlements.